**Earlier field values don't carry across a change of kind**

Values stored under a delegation setting are normally kept when an update skips them, provided the stored block and the update are both `multiagent_20261001` blocks. They are dropped when the update turns that setting into a different kind. For an agent in the Claude Managed Agents beta, the kind is given by the setting's `type`, and a new one such as `{"type": "disabled"}` replaces what was stored. Fields absent from the request then start at their defaults, so send any field that needs another value.